# Four mistaken beliefs about tool errors and the Claude tool runner (Python)

The tool runner is the beta Anthropic SDK feature, `client.beta.messages.tool_runner()` in Python, that drives the tool-calling loop for an application.

**"The runner still needs my schema dictionaries."** It does not. Alongside `model`, `max_tokens` and `messages`, its `tools` argument takes functions decorated with `@beta_tool`, as in `tools=[create_calendar_event, list_calendar_events]`. Appending `.until_done()` produces the final message.

**"My decorated function must set `is_error` when it fails."** A `@beta_tool` function simply raises, and the runner wraps the error:

```python
if attendees and len(attendees) > 10:
    raise ValueError("Too many attendees (max 10)")
```

The same goes for the rest of the plumbing in a `while response.stop_reason == "tool_use"` loop. With the runner there is no `try/except` to write, no `tool_result` block to assemble and no `messages` list to extend, since the SDK manages those internally.

**"An error result is a separate block type."** In a hand-written loop, where the developer does set the flag, a failure is an ordinary `tool_result` with one extra field. Here `block` is the `tool_use` block and `exc` is the caught exception:

```python
{"type": "tool_result", "tool_use_id": block.id, "content": str(exc), "is_error": True}
```

Both the flag and the text reach Claude.

**"A reported error ends the conversation."** Consider a hand-written calendar agent on `claude-opus-5-6` that is asked for an all-hands with 15 invitees and returns "Too many attendees (max 10)" as an error result. The expected reply reads: "I tried to schedule the all-hands but the calendar only allows 10 attendees per event. I can split this into two sessions, or you can let me know which 10 people to prioritize."